**Questions and answers on the verdicts of a Claude 3.5 Sonnet judge**

In the Claude Cookbook guide "Retrieval augmented generation" (July 2, 2024), Claude 3 Haiku answered 100 questions using retrieved documents. Claude 3.5 Sonnet then judged every Generated Answer against a reference Correct Answer.

*Did a longer answer lose credit?* It did not, provided that it contradicted nothing and omitted nothing critical. One reference said that PDFs can be uploaded so that Claude processes and summarizes them, making them easier to digest. The Generated Answer added detailed steps and implementation details, and Claude 3.5 Sonnet passed it.

*What about added context?* On the Text Completions API, both answers said that a prompt missing the "\n\nHuman:" and "\n\nAssistant:" turns results in an API error. The Generated Answer also discussed formatting and ordering. The judge marked it correct because the essential message matched.

*Were added examples accepted?* They were. A question on system prompts had two key points. Text Completions expects the system prompt as text before the first "\n\nHuman:" turn, while the Messages API takes it in a dedicated "system" parameter. The Generated Answer covered both and supplied concrete examples, which the judge called helpful. Different formatting, small wording changes and a missing minor detail were tolerated elsewhere in the run.

*Did every verdict parse cleanly?* No. Verdicts are XML, and the log recorded `ERROR:root:XML parsing error: mismatched tag: line 13, column 2`. That verdict's explanation included the literal tags `<thinking>` and `<answer>` with no closing tags. The judge had nonetheless written `<is_correct>true</is_correct>`.